To keep Claude working on a task across many rounds, something has to act at the moment it tries to exit the session. A stop hook does this by intercepting the exit and supplying the original prompt once more. Because the files modified in the last round are still there, Claude sees that work and improves on it, and the cycle repeats until completion. These steps make up each iteration of Ralph Loop, a Claude Code plugin.